`$client->beta->sessions->delete()` deletes a Managed Agents session. The method is part of the beta namespace of the Claude PHP SDK and is called with the session's ID as a positional argument. It differs from `$client->beta->sessions->resources->delete()`, which detaches a single resource from a session, and from `$client->beta->environments->delete()`, which deletes an environment.

```php
$client->beta->sessions->delete($session->id);
```